**Want to check whether a long document fits before sending it to a Claude model. There's no `context_window` field that I can see. What do I compare against?**

Compare against `max_input_tokens`. That is the name the Models API gives the context window. The similarly named `max_tokens` on the same model object measures something else: the maximum number of output tokens.

```python
m = client.models.retrieve("claude-opus-4-8")
context_window = m.max_input_tokens
output_limit = m.max_tokens
```

That is the Python SDK, and the raw JSON response uses the same two names. The values can be far apart. The record for Claude Opus 4.8 shows `max_input_tokens` as 1000000 and `max_tokens` as 128000, so using the wrong field would make your check reject documents against the much smaller output figure.